Classifying a proposed engagement against the state test is a task that Anthropic's Claude for Legal assigns to `/employment-legal:worker-classification`, part of the employment-legal plugin. High-risk flag detection on a termination comes from `/employment-legal:termination-review`, and offer letters and restrictive covenants are checked with `/employment-legal:hiring-review`. Wage/hour and employment questions get jurisdiction-aware answers from `/employment-legal:wage-hour-qa`. The plugin learns a practice's jurisdictions and escalation rules during its cold-start interview.